`max_jwt_lifetime_seconds` is the setting on an Anthropic federation issuer that sets the longest token lifetime accepted in a Workload Identity Federation exchange for the Claude API. For Entra Workload Identity on Azure Kubernetes Service (AKS), the Claude Console's **Connect workload** wizard sets it as follows:

```json
{ "max_jwt_lifetime_seconds": 7500 }
```

A tenant token-lifetime policy or Continuous Access Evaluation (CAE) can extend the Microsoft Entra `client_credentials` token past 7,500 seconds. In that case exchanges fail until you raise the value.